**Both are AWS, so the browser use model list on Claude Platform on AWS is identical to bedrock-runtime's, correct?**

Close, but two models short. Claude Platform on AWS lists 11 models for the browser use tool through the Messages API, and Amazon Bedrock (bedrock-runtime) lists 13. The 11 are Claude Fable 5.2, Claude Fable 5.1, Claude Fable 5, Claude Opus 5.6, Claude Opus 5.5, Claude Opus 5, Claude Opus 4.8, Claude Sonnet 5.6, Claude Sonnet 5.5, Claude Sonnet 5, and Claude Haiku 5.5. That is the bedrock-runtime list with Claude Mythos 5.2 and Claude Mythos 5.1 removed, so a `browser_toolset_20260801` agent built on a Mythos model needs another model on Claude Platform on AWS.